# Prompt Review: Improving Requests to Claude's Candid Connector

The Candid connector, a beta feature on paid Claude plans, lets Claude search Candid's nonprofit and foundation data. The review below looks at three draft prompts.

**Draft 1**

> organizations in the Northeast

*Comment:* The region is too broad. The connector performs best when the place is specific, so "nonprofits in Brooklyn, New York" or "foundations serving rural Montana communities" is a better model.

**Draft 2**

> homeless youth housing

*Comment:* These are bare keywords. Describe what the organizations do: "organizations helping homeless youth find permanent housing." The connector uses AI to identify relevant terms in Candid's taxonomy, the Philanthropy Classification System, and it bases those terms on your description.

**Draft 3**

> healthcare nonprofits

*Comment:* Only one filter is present. Results improve when several are combined, as in "Healthcare nonprofits in Texas with Platinum transparency seals." Choose the seal that matches what you need to see. Bronze stands for basic core organization information, Silver for program information and organizational details, Gold for detailed financials and demographics, and Platinum for the most comprehensive information, impact metrics included.

**A prompt that passes review**

> Find nonprofits working on food access in Seattle that are highly transparent.

It names a city, describes the work and states a transparency criterion. Claude identifies the geographic area and the relevant taxonomy terms, then applies location, subject and transparency seal filters.

After the first answer, follow-up questions take the research further, for instance "Are there similar organizations in other states?"